**Why Claude Code shows an error immediately instead of retrying**

When a gateway asks Claude Code to wait more than 60 seconds, Claude Code stops its automatic retries and surfaces the error right away, unless the session is a `CLAUDE_CODE_RETRY_WATCHDOG` session. When retries continue, the requested delay is a minimum: the next automatic retry comes no sooner than that. The gateway communicates the delay through the `retry-after` response header, which it should write as integer seconds rather than in HTTP date form.